**Q: Token-limit retries in Java: how do I keep the doubling from running forever?**

Set a ceiling, and touch the parameters only when the stop reason is `max_tokens`. With the Java SDK's beta tool runner:

```java
long ceiling = 8192;

for (BetaMessage message : runner) {
    if (BetaStopReason.MAX_TOKENS.equals(message.stopReason().orElse(null))) {
        long current = runner.params().maxTokens();
        if (current >= ceiling) {
            break;
        }
        long doubled = Math.min(current * 2, ceiling);
        runner.setNextParams(runner.params().toBuilder().maxTokens(doubled).build());
    }
}
```

Each `setNextParams()` call discards the truncated message and resends the turn with a bigger budget. At the ceiling (8192 is an example value), the `break` accepts the truncated response. Turns that finish normally never enter the branch, so the runner appends them automatically and the loop exits when there are no more tool calls.